In a growing conversation on the Messages API, a developer can have the cache point advance without placing breakpoints by hand. One `cache_control` field in the request body is enough for the system to cache the last cacheable block and keep shifting that point forward. Block-level cache control can still be used at the same time where finer tuning is wanted. The feature is called automatic caching, and its February 19, 2026 launch covered the Claude API and Microsoft Foundry.